A context window acts as "working memory" for a Claude model. It consists of all the text the model can reference when generating a response, and the response being written belongs to it too. It should not be confused with the large corpus of data the model was trained on, which is a different thing.